**Q: My plan for better prompt cache hits with Claude is to put the unchanging material at the top of each request and leave the system prompt alone mid-session. Am I on the right track?**

Yes, that matches two principles in Anthropic's April 2, 2026 article on agent harness design. The first is "static first, dynamic last": order each request so that stable content, such as the system prompt and tools, comes first. The second is "messages for updates": when Claude needs new information, append a `<system-reminder>` in the messages instead of editing the prompt. Both aim at cache hits, since the Claude API writes context up to a breakpoint to the cache and checks whether it matches a prior entry.